Every tool call in a reply can be answered by one iterator chain in Rust. For a weather tool whose input type is a `GetWeather` struct with a `city` field, the chain destructures each call's input, formats a response, and gathers the responses into a list. In the beta Anthropic Rust SDK for the Claude API, the chain starts at `reply.tool_uses()` and ends at `.collect::<anthropic::Result<Vec<_>>>()?`, with `parse_input()` and `result()` in the closure between them:

```rust
let results = reply.tool_uses().map(|call| {
    let GetWeather { city } = call.parse_input()?;
    Ok(call.result(format!("It's sunny in {city}")))
}).collect::<anthropic::Result<Vec<_>>>()?;
```